**Q: Surely an agent on the Claude API finishes tasks more often than a rigid pipeline, since it can adapt when things change?**

No. Agents have a lower successful task completion rate than workflows, and their behavior is less predictable. An agent is a system in which Claude gets basic tools and makes its own plan. A workflow, your rigid pipeline, is a predefined series of calls to Claude.

Adaptability lets an agent take on a wide variety of tasks, including situations nobody anticipated during development, but it doesn't raise the success rate above a workflow's. In a workflow, Claude focuses on one subtask at a time, which generally leads to higher accuracy, and execution is more predictable and reliable.